**So with preserved thinking, once a system prompt is rendered it can never be regenerated, even after compaction or when the user hits reset?**

That overstates it. Preserved thinking, on Claude API models such as Claude Fable 5.2, validates replayed thinking blocks against the system prompt, tools and messages that produced them, which is why the prompt stays frozen during ordinary turns. Three deliberate boundaries allow a fresh render: a new conversation, a reset the user invokes, and a request after compaction that sends no thinking blocks. Note the condition on the last one, since a post-compaction request that still carries thinking blocks is not a boundary. Declare each boundary in your logs, so that a prompt diff appearing there is not mistaken for a bug.